**Can `inputSchema` be null on an MCP tool?**

No. SEP-1613, the Model Context Protocol (MCP) proposal created on 2025-10-06, states that a tool's `inputSchema` field, the JSON Schema for the tool's input, MUST NOT be `null`. That holds even for a tool with no parameters, which should use a real schema such as `{ "type": "object", "additionalProperties": false }`.

The same part of the proposal sets a general validity rule: every embedded schema MUST be valid according to its dialect. That is the JSON Schema version declared in its `$schema` field or, when the field is absent, the default of JSON Schema 2020-12. SEP-1613 is preserved as a historical record, and the current MCP specification and changelog are authoritative.